**How should my UI render thinking summaries from Claude Opus 5.6?**

*I set the `display` field of `thinking` to `"summarized"` on the Messages API and now get text in some `thinking` blocks. How do I lay that out, and can I treat it as a verbatim record of what the model wrote?*

Walk through the response content in order. Render every `text` block, render every `thinking` block that has content, and skip the empty ones on screen.

Don't treat the summaries as verbatim. They aren't the original wording from Claude Opus 5.6 (`claude-opus-5-6`), so use them for display and nothing else. The same guidance covers the beta `"updates"` value, which summarizes only progress updates, the longer text between tool calls. You can also prompt the model for progress updates.